**Q: How bad is India's court backlog, in numbers?**

Anthropic's case study on Adalat AI, a legal-tech nonprofit, gives these figures. India has more than 50 million pending court cases, and the average case takes more than 12 years to resolve. At the current pace, the case study says, clearing the backlog could take centuries. People awaiting trial make up 76% of India's prison population, and the burden falls hardest on the poor and marginalized. Judges are also scarce: India has roughly 20 judges per million people, compared with 150–200 in developed countries. Adalat AI CEO Utkarsh Saxena said that with such delays "justice often arrives too late to matter."